Lena does client setup at a firm serving restaurants. Every new client means entering the business, its bank details, its freelancers and its benefits from scratch. She wants to see which new records could be made through Claude's connection to the firm's payroll platform.

That platform is Check, and the Check server connects Claude to the Check Payroll API. Its Claude marketplace listing includes these creation tools:

```
create_company
create_company_group
create_contractor
create_bank_account
create_benefit
create_company_benefit
create_communication
create_company_provided_document
create_component
```

Judging by name, `create_company`, `create_bank_account` and `create_contractor` line up with Lena's business, bank and freelancer entries, while benefits have two tools, `create_benefit` and `create_company_benefit`. The listing names onboarding businesses and workers, configuring benefits and deductions, and creating embeddable component links among the server's uses.